# Five wrong assumptions about dynamic workflows

Each claim below is a plausible guess about Claude Managed Agents (beta) agents that use the `multiagent_20261001` type, which Amazon Bedrock does not offer. A dynamic workflow is a program the agent writes to run many agents, and a workflow run is its background execution.

**"My code has to call an endpoint to launch a run."**
No extra call is involved. The work is described in a `user.message`, and the agent determines whether a run starts and when. Guidance in that message or in the system prompt shapes the choice.

**"A permission policy can gate the launch."**
Policies govern the tools called by a run's agents. Starting the run falls outside them.

**"Enabling `workflows` gives me workflows only."**
Setting `multiagent.type` to `"multiagent_20261001"` and enabling `workflows` turns the feature on, but delegation is on by default too. This Python argument leaves both active:

```python
multiagent={"type": "multiagent_20261001", "workflows": {"type": "enabled"}}
```

Adding `"subagents": {"type": "disabled"}` removes delegation.

**"The settings come as a bundle."**
There are three, and each is enabled or disabled separately. `workflows` and `subagents` start enabled, and each has its own `predefined_agents` list of up to 20 agents. `subagents` covers delegation to listed agents and to agents that the agent defines itself. `advisor` starts disabled, lists no agents and takes a `model`.

**"Sending `null` removes a feature."**
For `workflows` and `subagents`, `null` restores the default, which is enabled. Only `{"type": "disabled"}` turns either one off, and it then stays off until an update turns it back on.